**Q: In the Bio-Research plugin's problem-selection guidance, "iteration" is listed as part of a research story. What does that look like, and how is the "approach" supposed to be described?**

Skill 8 (Integration and Synthesis) of the scientific-problem-selection skill writes iteration as a loop: "we wondered X → did Y → found Z → interpreted as W". A question leads to an action, the action yields a finding, and the finding gets an interpretation. The new idea or approach is the researcher's angle on the problem. Skill 8 characterizes that angle as perturbation, measurement or theory, and as being either logic or technology.